**Verify issuer** is an optional step in the Claude Console's Connect workload wizard for Workload Identity Federation. It dry-runs the configuration of the issuer, meaning the OIDC identity provider being registered, before the wizard creates any resource. The check confirms that Anthropic can fetch and parse the JWKS, the public keys that verify JWT signatures, from the URLs entered. Reachability problems and configuration mistakes therefore surface early.